A fishing cooperative's developer wrote a cron job that issues a new credential and restarts containers whenever the word "authentication" shows up in an error. Tonight it fired while Claude's access to the catch-report server was interrupted.

The trigger was `authentication service unavailable`, logged by the tunnel client of a Claude Enterprise MCP tunnel. That message and `HTTP 503 Service Unavailable` call for the same response: wait. The tunnel client retries by itself, and a new token doesn't help with either.

He should exclude both strings from the job. Token replacement belongs to other messages: `HTTP 401 Unauthorized`, after checking the token's status on the tunnel's page, and `invalid credential` when the connect token belongs to another tunnel.